A team starting a new sprint may need to size its backlog against who is actually available once paid time off (PTO) and meetings are counted. It may also have to separate P0, must-ship items from stretch items, or deal with unfinished work carried over from the last sprint. Each of these situations appears in the description of one skill in the product-management plugin of Anthropic's anthropics/knowledge-work-plugins repository: `sprint-planning`.